The `/client-comms-log` skill in Anthropic's legal-clinic plugin, part of the claude-for-legal repository, is append-only: it adds entries to a case's communications log and does not edit past ones. If an entry turns out to be wrong, the fix is a new entry that references the mistaken one and corrects it. The skill gives its reason in these words: "The integrity of the log depends on not rewriting history."